**Looking for an action field in a seed catalogue agent**

A seed merchant's agent edits stock lists in a desktop catalogue. The developer's parser looks inside each call's input for a field saying what to do, finds nothing, and skips the call.

With Claude's computer use toolset, `computer_toolset_20260801`, there is no `action` field. Each call is a `tool_use` block with an `id`, the member tool as `name`, `"toolset_name": "computer"`, and an `input` holding only that member's parameters. This one asks for a full-resolution view of a region:

```json
{
  "type": "tool_use",
  "id": "toolu_01Kf7k2WpB4zQx6sC9dR3hTf",
  "name": "zoom",
  "toolset_name": "computer",
  "input": { "region": [100, 200, 400, 350] }
}
```

Inputs differ by member. A `scroll` call can carry `{"coordinate": [500, 400], "scroll_direction": "down", "scroll_amount": 3}` to move down three wheel clicks, and a `key` call can carry `{"text": "Tab", "repeat": 4}` to press Tab four times.